**`format`, `enum` and `required` in a strict `input_schema`**

The `input_schema` of a strict tool (`strict: true`) is the JSON Schema that the Claude API enforces on tool inputs. `{"type": "string", "format": "date"}` constrains a property to a date, and `enum` restricts an integer to listed values. A property can also stay out of `required`, as `passengers` does in this Python definition:

```python
{
    "name": "search_flights",
    "strict": True,
    "input_schema": {
        "type": "object",
        "properties": {
            "destination": {"type": "string"},
            "departure_date": {"type": "string", "format": "date"},
            "passengers": {"type": "integer", "enum": [1, 2, 3, 4, 5, 6, 7, 8, 9, 10]},
        },
        "required": ["destination", "departure_date"],
        "additionalProperties": False,
    },
}
```